**`fallback_credit_token` minted mid-server-tool-loop**

A `fallback_credit_token` in the beta Claude Messages API that was minted in the middle of a server-tool loop, and whose partial content was continuable, may only be redeemed with the appended-assistant form. That form is the original request body plus one `assistant` message holding the partial text and paired server-tool blocks streamed before the refusal. If an exact-body retry is rejected with a 400 saying the token must be redeemed by continuing the partial response, send the retry again in the appended-assistant form.